"If it crashes, Claude will sort it out," says the comment in a pull request for a board game café's event planner. The planner gives Claude a small Python helper that loads a list of upcoming tournaments:

```python
def process_file(path):
    # Just fail and let Claude figure it out
    return open(path).read()
```

The helper is bundled in an Agent Skill, a `SKILL.md` instruction file packaged with files such as executable scripts. For such scripts the principle is "Solve, don't defer": the script handles error conditions itself and does not pass them on to Claude. The function above is the standard bad example, since it simply fails and leaves Claude to work out what happened.

The reviewer asks for explicit handling: catch `FileNotFoundError` and create a default file, and catch `PermissionError` and return a default value.